**Q: I'm new to the On-Call Kit and was poking around the anthropics/oncall-kit repo on GitHub when I found `test-fixtures/corpus/threads/INC-2011.md`. Is that a real outage someone wrote up, and what does it walk through?**

No, INC-2011 is invented. Its heading reads "INC-2011 — 2026-06-25 (FICTIONAL — test fixture)". The thread models a CI (continuous integration) on-call investigation. At 14:38 alerts-bot reports `ci-failure-rate` firing, and the responder, Priya Shah, scopes it by comparing failure rate by pipeline for 6h versus yesterday:

```
sum(ci.test.failures) by (pipeline)
```

She then checks the timeline (the releases feed plus merges to ci/ paths in the last 2h) and reads one full failure log from the log store. The root cause is "runner image update env regression (second time)", and the fix is "pin image". At +26m the metrics are back to baseline and she resolves it.